**A strict umask and self-hosted Claude Managed Agents**

On a shell whose umask is tighter than `022`, extracted binaries end up without execute permission for other users. For self-hosted Claude Managed Agents, that leaves the server container unable to launch them. Reset the umask and unpack the release archive a second time, which also puts you in the `compose` directory used for the remaining steps:

```bash
umask 022
tar -xzf <archive>.tar.gz && cd <archive>/compose
```

Here `<archive>` stands for the archive's file name minus the `.tar.gz` ending.